**Agent SDK, TypeScript: `setModel()` failed with a model "not found" message. Is my session dead, and how do I list valid models?**

The session is still alive. In the Agent SDK, `setModel()` fails with this message when Claude Code can't confirm that the named model exists:

```text
Model 'claude-opus-9' not found
```

After the failure, the session keeps running on its previous model. To find out what you can switch to, call `supportedModels()` in the TypeScript SDK, which lists the models available for a switch, and pass one of those to `setModel()`.